Google Application Default Credentials are what the `ant` CLI uses to call Claude Models on Google Cloud (Anthropic managed). They take the place of `ant auth login` and of an API key for this platform. Other settings can take precedence over the Google Cloud ones: an API key, an authentication token, a configuration profile, or Anthropic's federation variables. Check which competing settings to leave unset before running a command.